`{ type: 'user.interrupt' }` is the complete payload for interrupting a running Claude Managed Agents session. It is sent as a normal event, in the `events` array of the usual send call. The session does not halt on receipt: it runs until it reaches a safe boundary and goes idle there. For that reason the client should go on draining the event stream until the session is truly done. In the TypeScript SDK:

```ts
await client.beta.sessions.events.send(session.id, {
  events: [{ type: 'user.interrupt' }],
})
```